An engineer at a property management firm is writing an assistant that can look up leases and open repair tickets. He wants it to know which employee is using it, to check each action against what that employee may do, and to keep a record of what happened. The Ory Agent Plugin for Claude Code has a skill for this, `ory-build-agent`. Its marketplace description says it helps build your own AI agent that authenticates the user, authorizes every tool call against Ory Permissions, and records structured activity. It does this by dropping the package `@ory/argus` directly into the Claude Agent SDK. For the engineer, the three parts line up with his three wishes: authentication identifies the employee, the check against Ory Permissions covers each tool call, and the structured activity is his record.